A new hire at a company that produces corporate broadcasts is reading through the Windows meeting code and hits three objects whose jobs she can't guess, including one named with a bare three-letter abbreviation.

The Zoom plugin's singleton hierarchy guide, in anthropics/knowledge-work-plugins, describes all three as Windows-only controllers in the Zoom Meeting SDK. According to the guide, `IMeetingAANController`, obtained with `GetMeetingAANController()`, covers Advanced Audio Networking, which is how it expands AAN. It lists `IMeetingRemoteSupportController`, obtained with `GetMeetingRemoteSupportController()`, for remote support features. The one closest to her team's work is `IMeetingProductionStudioController`, obtained with `GetMeetingProductionStudioController()`, which the guide assigns to production studio and broadcast features.

Each is a Level 2 controller reached directly from the meeting service, and the guide marks each as a leaf with no helpers beneath it.

```cpp
IMeetingProductionStudioController* studioCtrl = meetingService->GetMeetingProductionStudioController();
```